A platform engineer sees a shopper's second message land on a different server process from the first. She needs to know whether the agent still remembers which products it looked up, and why an id read long ago in a lengthy session might be refused.

In the reference agents of anthropics/commerce-agents, provenance (the record of ids a session has read) lives on the session state, `ShoppingSessionState` or `MerchantSessionState`. It is saved with the session when the request or turn ends, using `SessionStore` in `examples/demo_common/sessions.py`, which keeps a versioned state document beside the transcript. A request on another process loads that document. The record is bounded: each provenance map keeps only its newest `PROVENANCE_CAP` records, through `remember` in `commerce_common/types.py`. Once an older id has been dropped, the agent needs a fresh read of it.